**Q: I've got an allow rule for my Playwright MCP server, yet Claude Code in auto mode blocked a click. Doesn't an allow rule always win?**

No, not for this kind of action. Claude Code 2.1.340 (December 8, 2026) changed auto mode to block browser and simulator actions from MCP (Model Context Protocol) servers when auto mode's safety check flags them, even if a rule allows them. Playwright clicks are one example. The block depends on the safety check flagging the action, so your rule can be written correctly and a flagged click is still stopped.